**Q: M2Immo plugin: what does consulter-le-catalogue do?**

`consulter-le-catalogue` is one of the two skills in M2Immo, a plugin in the Claude marketplace. It searches, compares and checks new-build homes and land in France within the M2Immoneuf catalogue, and it carries the process as far as putting the client in contact. Its description, written in French, reads: "Rechercher, comparer et vérifier des logements neufs et terrains en France dans le catalogue M2Immoneuf, jusqu'à la mise en relation client." Placing residences on a map with distances to work, a train station or a school is described under the plugin's other skill, `comparer-programmes-et-lieux`.